A data-analysis notebook assistant runs on Claude Mythos 5.1. Its developer would like a different model to write the summary when a session gets long, while recent turns stay intact.

The two kinds of server-side compaction in the Claude API differ here. Threshold compaction writes its summary with the model named in the request. An on-demand compaction request (beta `compact-2026-09-04`; check model and platform availability first) can name another supported model, so it fits this goal.

There is a condition. Mythos 5.1 has preserved thinking, where each `thinking` block is checked against the conversation that produced it. Thinking in the kept turns stays valid only if every compaction request since it was produced ran on a model with preserved thinking. She therefore picks the summarizing model from that group, because one compaction on a model outside it invalidates that thinking.